Removing records from AGRI, the cloud farm-management platform, is handled by delete tools that carry a destructive marking, which is meant to have Claude ask before an irreversible change. Application orders are removed with `agri_delete_application_orders`, goods issues with `agri_delete_goods_issues`, goods receipts with `agri_delete_goods_receipts`, and harvest tags with `agri_delete_harvest_tags`. These four appear in the tool list for the agri-mcp.tcit.cl connector in the Claude marketplace.